Zero data retention (ZDR) customers have their own route on a platform that offers Enterprise Frontier Safeguards (EFS) through Claude Platform. When a customer gets ZDR instead of EFS, the platform sends their requests through the workspace for ZDR traffic. A customer covered by neither program is handled differently: their requests go through the workspace without EFS.